**Q: I've been running a shopping chatbot for a while and want to move it onto Anthropic's commerce packages. `/scaffold-commerce-agent` is the command for that, isn't it?**

No, an agent that already exists goes to `/review-commerce-agent`. Both commands belong to commerce-builder, the Claude Code plugin in the GitHub repository `anthropics/commerce-agents`. `/scaffold-commerce-agent` is meant for a shopping or merchant agent, assistant, or chatbot that is just being started. It interviews you about your stack, plays the plan back to you, and then scaffolds a shopping agent, a merchant agent, or both on the repository's reference packages. The plugin installs with these two commands:

```bash
claude plugin marketplace add anthropics/commerce-agents
claude plugin install commerce-builder@claude-commerce-agents
```